**Q: I have no opinion on grader types and honestly wouldn't know how to answer. Will `/claude-api build-eval` leave me stuck on open-ended questions?**

No. This `claude-api` skill command leads with recommendations. Decisions such as the grader type, where the inputs come from, what "good" means and which guardrails matter are presented as multiple-choice questions through the `AskUserQuestion` tool. The suggested option is listed first and labelled "(Recommended)".

If you trust the defaults, you can click through them in seconds. If you do care about one point, say where the inputs come from, you override it right there and accept the rest. Two exceptions apply: the sign-offs on the inputs and the grading method need a clear yes in prose, and where `AskUserQuestion` isn't available (headless runs) the interview asks one short question at a time.